**`~/.claude/uploads/<session-id>/` in Claude Desktop SSH remote sessions**

`~/.claude/uploads/<session-id>/` holds the files that a user attached to a message during a Claude Desktop SSH remote session. The folder is on the host, the machine where the remote server and the Claude Code engine run, inside the SSH user's home directory. Ending the session doesn't remove these files, so the attachments remain on the host afterward.